A supply planner at a food distributor doesn't trust a single number. When he looks at a forecast, he wants to think in terms of different ways things could unfold, and to see the spread of outcomes that goes with each. He uses Claude and is checking whether Mantic, the marketplace plugin tagged "Explore judgemental forecasts", has tools for that.

Mantic lists four scenario tools for Claude: `propose_scenarios`, `add_scenarios`, `get_forecast_scenarios` and `get_scenario_cdfs`. The first two names refer to proposing and adding scenarios. The third refers to getting a forecast's scenarios, and the fourth to getting scenario CDFs. That last tool is the one closest to his interest in the spread of outcomes, since Mantic's listing describes examining cumulative probability distributions as one of the things it helps users do.